**Automatic control, non-null `attestation`: how many kinds of attestation does my code need to handle? This is for the Compliance API Security posture endpoint.**

One. Every attestation that the response shows on an automatic control is an accepted risk. Completed and Failed attestations on automatic controls are never shown.

When the automatic check fails and the accepted risk is in effect, the control counts as passing, and the Security posture page shows Passed:

```json
{
  "status": "failed_check_accepted_risk",
  "rating": "passed",
  "current_value": "Off",
  "desired_state": "On"
}
```

That excerpt omits the other fields, including the `attestation` object. Read its `state` as well, because an accepted risk can be shown while it is not in effect. While the check passes on the accepted value, `attestation` is `null`.